**Why life sciences AI is hard, and where Benchling fits**

Anthropic's case study on Benchling describes building effective AI in life sciences as uniquely challenging and gives three reasons. Biological data is fragmented, highly specialized and complex. Scientific workflows are nuanced and often opaque to machines. Intellectual property concerns are also significant.

The work that AI could take over is nonetheless large. Ashu Singhal, Benchling's co-founder, put a figure on it: "Up to 25% of scientists' time is spent on capturing and aggregating data." He called this "Time that could be spent on actual science." The case study observes that the pattern holds at universities and at advanced biopharma companies alike, where researchers still transcribe results by hand, aggregate data in spreadsheets and check analyses line by line.

Benchling is a research and development (R&D) platform for biotech. Scientists work in it daily to manage data, document experiments, run analysis and collaborate. According to the case study, Benchling uses Claude in Amazon Bedrock to embed AI agents directly into these existing workflows, so that tedious tasks are automated for researchers who handle complex biological data.

That approach produced three AI assistants powered by Claude: Data Entry Assistant, Notebook Check and SQL Assistant. Benchling aimed each one at a separate pain point in scientific research. Data Entry Assistant addresses the structuring of raw records, Notebook Check addresses the review of documentation, and SQL Assistant addresses querying data.